A clinical researcher must present results for several patient groups on one page, and she fears readers will seize on whichever group looks best. Anthropic's clinical-trial-protocol skill, from the anthropics/healthcare repository, has the protocol present subgroup results as forest plots. Each subgroup's treatment effect is shown with its 95% confidence interval, and the overall treatment effect appears for comparison so that consistency can be judged visually. The effect is a mean difference, an odds ratio (OR) or a hazard ratio (HR).

The skill attaches cautions to these results. Subgroup analyses are not adjusted for multiplicity, even though multiple subgroups are tested, so they carry a risk of false positives. They are reported with the exploratory analyses, clearly labeled as exploratory, with their limitations acknowledged.